Kwame runs a catering business and has an offer letter ready for a sous chef. He never gave Claude the candidate's email address, and he hasn't said whether he wants a copy for himself.

Both gaps are handled in the recipient steps of the DocuSign flow in the job-post-builder skill, part of Anthropic's Small Business plugin. In DocuSign's Recipients area, Claude is told to add the candidate as a signer with the role "Signer". If the candidate's name and email were not already provided, Claude asks for them, so Kwame would be asked for the missing address.

The sender's copy is optional. Claude adds the sender as a CC recipient if the user wants a copy, and asks when unsure. After these steps the envelope is still only saved as a draft until Kwame confirms that he has reviewed it and wants it sent.